An operations manager at a shipping firm wants the company logo, a footer line and page numbers on forty slides, and he wants them to come from one shared frame rather than forty copies.

In the structured decks of the pptx skill (from Anthropic's anthropics/skills repository), those items belong on a layout. The pptxgenjs call `defineSlideMaster()` creates a layout, and the skill uses one per slide frame: title, section divider, title only, chart + commentary, and table, with dark and light variants if the design alternates. Footer text, logo and `slideNumber` go on the layout, never on a slide.

Text regions on each layout are named placeholders carrying position, size, weight and `color`. Chart, image and table placeholders need a `color` as well. Without one, prompt text and arrays of runs come out hard-coded `000000`.